StudyFetch is a small education company based in North America and a customer of the Claude Platform, Anthropic's product for building with Claude. It uses Claude to turn educational content such as lectures, textbooks and course materials into personalized learning experiences for students. Anthropic's case study on StudyFetch lists, among the results the company achieved with Claude, the scale to serve millions of students globally.